**Q: My manager won't approve automation built on beta endpoints. Is managing claude.ai Enterprise users through the API still in beta?**

No. The Admin API's user-management endpoints for Claude Enterprise (claude.ai) organizations left beta on August 19, 2026. They cover members, invites, groups, and custom roles.

From that date, group and custom-role requests no longer required this header:

```
anthropic-beta: ce-user-management-2026-07-13
```

Scripts that still sent it were accepted unchanged, so existing automation didn't break. Expect to call these endpoints with curl: when the Admin API reached the `ant` CLI and the SDKs on August 26, 2026, the Claude Enterprise user-management endpoints were not included.